**`/advisor [model|off]` in Claude Code (deprecated)**

`/advisor` turns Claude Code's advisor tool on or off. The advisor tool consults a second model for guidance at key moments during a task. As its optional argument, the command takes `fable`, `opus`, `sonnet`, a full model ID, or `off`. Choosing `fable` requires Fable access. The advisor is deprecated and turns off starting in January 2027.

```
/advisor opus
/advisor off
```